**Where's the full message after `create(..., stream=True)`?**

*I call `client.messages.create()` with `stream=True` in the Claude API Python SDK and loop over the events. I assumed the SDK builds up the complete message in the background. How do I fetch it when the loop ends?*

That assumption doesn't hold for this form. `client.messages.create(..., stream=True)` is the low-level route: it gives you raw events and performs no final-message accumulation. The helper that does accumulate is `messages.stream()`, and its `get_final_message()` method returns the assembled message:

```python
with client.messages.stream(
    model="claude-opus-5-6",
    max_tokens=64000,
    messages=[{"role": "user", "content": "Write a story"}]
) as stream:
    for event in stream:
        print(event.type)
    message = stream.get_final_message()
```

You can still iterate events on the helper's stream, as the loop above shows.